`name` has to be identical on both halves of a custom tool served from a self-hosted sandbox in Claude Managed Agents (beta). One half is the `custom` entry in the agent's `tools`, and the other is the implementation your worker registers. An entry containing `"name": "get_order_status"` pairs with this Python SDK function:

```python
from anthropic import beta_async_tool

@beta_async_tool
async def get_order_status(order_id: str) -> str:
    """Look up an order in the internal fulfillment system by order ID."""
    return f"Order {order_id}: shipped"
```